# How to hold a multi-turn conversation in the TypeScript Claude Agent SDK

A session in the Claude Agent SDK is the conversation history that builds up while the agent works: prompts, tool calls, tool results and responses. Python keeps a session open through the `ClaudeSDKClient` object, but TypeScript has no equivalent client. You make separate `query()` calls and link them with an option.

1. Send the first prompt with no session options. This creates a new session.
2. Put that loop inside `try`/`catch`. A single-shot `query()` throws once it has yielded an error result, and an uncaught error would stop the script before the second prompt.
3. Add `continue: true` to every later call. The SDK looks up the most recent session in the current directory and resumes it, so your code never stores an ID.

```typescript
import { query } from "@anthropic-ai/claude-agent-sdk";

try {
  for await (const message of query({
    prompt: "Analyze the auth module",
    options: { allowedTools: ["Read", "Glob", "Grep"] }
  })) {
    if (message.type === "result" && message.subtype === "success") {
      console.log(message.result);
    }
  }
} catch (error) {
  console.error(`Session ended with an error: ${error}`);
}

for await (const message of query({
  prompt: "Now refactor it to use JWT",
  options: {
    continue: true,
    allowedTools: ["Read", "Edit", "Write", "Glob", "Grep"]
  }
})) {
  if (message.type === "result" && message.subtype === "success") {
    console.log(message.result);
  }
}
```

The word "it" in the second prompt works because the agent has the full context of the first call.

Older code may use `createSession()` with `send` and `stream`. That was the experimental V2 session API, and it was removed in TypeScript Agent SDK 0.3.142. Rewrite such code around `query()` and its continue, resume and fork options.